The developer of a PHP forum for gardeners wants Claude to suggest titles for new threads. She is porting a colleague's Python snippet, which spells the token setting `max_tokens`, and wonders whether the names carry over unchanged.

That one doesn't. The Anthropic PHP SDK calls Claude's Messages API with named arguments, and the token setting is written in camelCase as `maxTokens`. The client is `new Client()` from `Anthropic\Client`. Claude Opus 5.6 is selected with `Model::CLAUDE_OPUS_5_6`, where `Model` is `Anthropic\Messages\Model`. Each message is an array with `role` and `content` keys.

```php
<?php
require 'vendor/autoload.php';

use Anthropic\Client;
use Anthropic\Messages\Model;

$client = new Client();

$message = $client->messages->create(
    model: Model::CLAUDE_OPUS_5_6,
    maxTokens: 1000,
    messages: [
        ['role' => 'user', 'content' => 'Suggest a title for a thread about yellowing tomato leaves.'],
    ],
);
```